The Zoom Web SDK doesn't expose direct AI Companion controls, according to the AI Companion reference in the partner-built Zoom plugin for Claude. Account settings, meeting settings and host controls determine how AI Companion behaves, and the Web SDK respects these settings automatically. A web app can still check the meeting info for AI-related settings by passing a callback to `ZoomMtg.getCurrentMeetingInfo`:

```javascript
ZoomMtg.getCurrentMeetingInfo(function(result) {
  console.log('Meeting info:', result);
});
```